**Q: I live in the EU and use Claude. Where do I go if I need to reach Anthropic's support?**

Go to the Claude Help Center page titled "Designated Point of Contact for Users in the EU" and use the chat tool on that page. The chat tool lets users in the EU open a support inquiry with Anthropic directly from there.

The page is at https://support.claude.com/en/articles/11595103-designated-point-of-contact-for-users-in-the-eu. The chat tool there is also the channel that Anthropic names as its single point of contact for EU users under the DSA, so an EU user who starts an inquiry through it is using Anthropic's designated route.